A video-course platform's agent launches an encoder for each lesson. One encoder hung and its call never ended. After the agent shut down, other encoder processes were still running.

Async tools on the Claude Messages API let the application answer a slow call as running and send the result later, but the application runs the work, and the API measures no timeout. The work itself therefore needs a time limit so that every call ends. It should also stop when the application signals a stop, including any child processes such as the encoders. This Python stand-in shows the signal:

```python
import threading

stop = threading.Event()

def encode(lesson):
    if stop.wait(timeout=10):
        raise RuntimeError("The encoding was stopped.")
    return f"Encoded {lesson}."
```

The ten-second wait takes the place of real work. The application calls `stop.set()` when its loop exits.